The time saved by chatting with an AI is limited to the time you are present, because every step needs your direction. Getting past that limit means delegating an entire workflow and then checking whether the outcome can be trusted. Claude Academy's AI Fluency for Scientists (beta) course calls this working agentically and teaches it under the title "Learn to work agentically."